`MIGRATION.md` records what changed between 0.x and 1.x of `anthropic`, the Claude API's Python SDK, and it lives in the SDK's repository. It is the authoritative change list. Other upgrade guides can help with procedure, but where one of them says something different about a change, `MIGRATION.md` is followed. It is worth fetching when possible, and any disagreement found should be mentioned in the report on the upgrade.